A marketing manager at an online furniture shop needs to see which campaigns brought in orders last week. The company's data sits in ClickHouse Cloud, a fully managed analytical database, but she has never learned a database query language and usually waits for an analyst to be free.

ClickHouse Agents offers her another route. It is powered by Claude and built into ClickHouse Cloud, and it lets users query and explore their ClickHouse data through conversation. She does not have to write SQL, the language used to query databases, and she does not have to write orchestration logic, the code that coordinates the steps of a task. She asks about last week's campaigns in conversation and can keep exploring the data in the same way.